Take a Claude Platform on AWS workspace in `us-west-2`. A key that can be attached to it has to come from AWS KMS, be a single-region key in `us-west-2`, and belong to the workspace's own AWS account. A key kept in Azure Key Vault or Google Cloud KMS can't even be registered. These are the eligibility rules for customer-managed encryption keys, abbreviated CMEK.